Faith Ogundimu is a PhD candidate in cancer epigenomics research at RCSI and a Claude Science hackathon winner. Claude Science is Anthropic's AI workbench for scientific research. She is a featured speaker in Anthropic's on-demand webinar "Claude Science AMA: How to accelerate scientific discovery," where she describes how she is deploying agents into cancer research workflows and what she learned along the way.